# Recipe: configuring inputs for a three-tool writing assistant on the Claude API

This recipe covers an assistant that drafts museum exhibit labels. Its request declares a user-defined tool that saves a long draft, the text editor tool `text_editor_20250728` (for Claude 4 and later models) and the web search tool `web_search_20260318`.

**Step 1. Classify each tool.** The save tool is user-defined. The text editor is a client tool: Anthropic defines the schema and your application runs it. Web search is a server tool, executed on Anthropic's infrastructure.

**Step 2. Add samples where they are accepted.** `input_examples` provides example input objects that show Claude how to call the tool. The save tool and the text editor can both have it, and web search can't, because no server tool does. The wait tool and the toolsets `computer_toolset_20260801` and `browser_toolset_20260801` are excluded too, although they are client-side.

**Step 3. Choose a streaming mode for the save tool.** Add this property to its definition for fine-grained input streaming:

```json
"eager_input_streaming": true
```

Use `false` to keep standard buffered streaming. The setting applies per tool and exists only for user-defined tools, so leave it off the text editor and web search.

**Step 4. Decide on strict tool use.** Setting `strict` makes tool names and inputs follow your tool definitions. All three tools are eligible; the tools that aren't are `mcp_toolset`, the two toolsets named above and `wait_20261101`. If the save tool uses `strict: true`, keep code execution callers out of its `allowed_callers` array.